During code review at a kayak tour company, a colleague flags two lines in a runbook. They move a fresh certificate and key into the folder used by the containers that link Claude to the tide and trip planner. The author argues that moving a file is cleaner than overwriting it.

The reviewer is right for this case. On a Docker Compose install of a Claude Enterprise MCP tunnel with your own server certificate, the proxy doesn't see a file that `mv` or `install` replaced. The new files have to be copied over the old ones with `cp`, from the install's deployment directory:

```bash
sudo cp /path/to/tls.key data/tls.key && sudo cp /path/to/tls.crt data/tls.crt
```

Replace `/path/to` with the directory that holds the new files. Run it only after the new certificate passes its check, and repeat it for each install.